After Claude asks for a tool, a community theatre's Go box-office bot has to run it, send back the result and ask again. The volunteer who wrote that cycle by hand is tired of debugging it.

The Go SDK's beta tool runner handles the cycle and the conversation state. Call `client.Beta.Messages.NewToolRunner` with the tools first, as a `[]anthropic.BetaTool`, and the request second, nested inside `anthropic.BetaToolRunnerParams`. Ranging over `runner.All(ctx)` gives a message and an error at each step.

```go
runner := client.Beta.Messages.NewToolRunner(
	[]anthropic.BetaTool{findSeats},
	anthropic.BetaToolRunnerParams{
		BetaMessageNewParams: anthropic.BetaMessageNewParams{
			Model:     anthropic.ModelClaudeOpus5_6,
			MaxTokens: 1024,
			Messages: []anthropic.BetaMessageParam{
				anthropic.NewBetaUserMessage(anthropic.NewBetaTextBlock("Any seats left on Friday?")),
			},
		},
	},
)

for message, err := range runner.All(ctx) {
	if err != nil {
		log.Fatal(err)
	}
	fmt.Println(message)
}
```

`findSeats` is a tool made with `toolrunner.NewBetaToolFromJSONSchema`. A step that needs human approval calls for a manual loop instead.